The single-agent example in Anthropic's guide "Building Effective AI Agents" is a hypothetical research agent configured with the Model Context Protocol (MCP). In the scenario, MCP connects the agent to an organization's various systems, including content repositories, business tools and development environments. The example is meant to show that a single agent can handle a relatively complex task by drawing on multiple tools.